**Q: My team chats with our agents through the Managed Agents TypeScript MCP server from claude-quickstarts. Each person's usage goes on their own Claude account, right?**

No. With the TypeScript MCP server for Claude Managed Agents in the anthropics/claude-quickstarts repository (`managed-agents/mcp-server-typescript`), usage bills to the Anthropic credentials in the server's config, not to the chat user's account. That is intentional: non-technical users can start and talk to agents without holding API keys of their own.

The consequence is that everyone's sessions land on one bill, so size the workspace limits accordingly. The other lever for controlling spend is an agent-level session budget. When you set a Managed Agents budget, remember that its amount is in cents, so "500" means $5.